`text`, `tool_addition`, and `tool_removal` are the block types that make a `role: "system"` message in the Claude Messages API count as carrying content (tool changes are in beta). On supported models such as Claude Opus 5.6, a message of this kind has two positional requirements inside `messages`. The entry directly before it must be a `user` turn, or an `assistant` turn that ends in a server tool result. The system message must then either close the array or have an `assistant` turn directly after it. The API answers any other arrangement with a 400 error.